Mei, an IT administrator at a design agency, set up the project tracker as part of a group of tools shared with several Slack channels. A new client channel wasn't included, and designers there have been pasting task details by hand because Claude says it has no access to the tracker.

In Claude Tag, that kind of group is a bundle, and the link to the tracker is a connector. A connector is normally applied through **Assign access** on its own page. When a bundle holds the connector, Mei instead adds the client channel to that bundle's **Where it applies** list in Claude Tag's admin settings, and the channel then gets the connector from the bundle.

There is also an option that changes no settings: the designers can move the work to a channel the connector already covers.